**Does a session's event stream replay what I missed?**

*I expected to connect whenever and get the history from the top. Python SDK, self-hosted Claude Managed Agents.*

It doesn't. A stream delivers only the events that come after it opens, so open it before you send your message:

```python
with client.beta.sessions.events.stream(session_id) as stream:
    client.beta.sessions.events.send(
        session_id,
        events=[
            {
                "type": "user.message",
                "content": [{"type": "text", "text": "What is left to do?"}],
            },
        ],
    )
    for event in stream:
        ...
```

Here `client` is an `Anthropic()` instance and `session_id` is your session's ID.

Timing matters in a second way. Confirm that the session is idle first, in the server's console or with `ant beta:sessions connect`. If an earlier turn is still running and your loop stops when a turn ends, that earlier turn's end can stop it before your reply arrives.